A quiz-show research desk wants a "show your work" panel listing what each fact-checking helper handed back and the plan that tied them together. The developer can't find either in the session's events.

The checks run as a workflow in Claude Managed Agents (dynamic workflows, beta, header `managed-agents-2026-04-01`), meaning a program that the agent writes to run many agents in threads and combine their results. Three things stay out of the client's view: the result each thread returns to the workflow, the tool calls the agent makes to start and manage runs, and the workflow's code.

The code has a way around it, because the client can ask the agent for the workflow. For progress, the panel can use `workflow_run.phase_started` and `workflow_run.phase_ended`, and `workflow_run.status_ended` marks the end of the run.